**Q: My session doesn't have `/claude-api build-eval`. My understanding is that the single-agent-loop skill can still carry on, with Claude doing that part manually. Is that correct?**

That is correct. The single-agent-loop skill, from Anthropic's single-agent-loop-kit repository, relies on six commands, including `/claude-api build-eval` and `/skill-creator`. For the case where one is missing, its instruction to Claude reads: "If one of them is not available in the session, say so and do that part by hand from the step file." Claude is therefore told to report that the command is missing and then do the work itself, following the step file. Step files are the skill's per-step instructions, such as `steps/01-baseline.md` or `steps/03-fold.md`.